A published compliance date should not be treated as binding until the rule's status has been confirmed at the Federal Register docket or with outside counsel, because final rules are often stayed, enjoined, delayed or rescinded after they appear. Claude gives that warning in a "⚠️ RULE STATUS UNVERIFIED" banner above the header when it has no tools connected to check the status. Every due date then carries the tag `[due date per published rule — status unverified]`. Both measures are required by policy-diff, the regulation-to-policy comparison skill in Anthropic's claude-for-legal repository.